**Our PHP export of Claude cost analytics loops with `pagingEachItem()` and occasionally dies with a 410. I thought the SDK took care of all that?**

It takes care of part of it. For the beta Usage and Cost Analytics API, Anthropic's SDKs and the `ant` CLI send the `analytics-usage-cost-2026-08-24` beta header and fetch further pages. PHP does the fetching through `pagingEachItem()`, and Ruby through `auto_paging_each`.

An SDK iterator can still receive HTTP 410. That status means the paging cursor expired when the analytics data refreshed partway through your read. The fix is to begin the read again at the first page. Catch the 410 around the whole loop rather than around one item, and make sure that rows collected in the failed attempt aren't counted twice.